When a customer asks why the unit price on a make-to-order job falls steeply at higher volume, two figures answer the question: the total one-time cost of getting the machine ready, and that cost's share per unit at each quoted quantity. Spreading this cost over the quantity is also the reason quantity breaks exist. Anthropic's Claude for Manufacturing plugin displays both figures on the setup line of its `quote-build` skill, which ranks that line as the most important for understanding such a quote.